**What's the full command sequence for a script-based PDF form filling workflow in an Agent Skill, failure path included?**

Each step in the Skill's instructions can state the exact command for its bundled Python script:

```markdown
**Step 1: Analyze the form**
Run: `python scripts/analyze_form.py input.pdf`
This extracts form fields and their locations, saving to `fields.json`.

**Step 2: Create field mapping**
Edit `fields.json` to add values for each field.

**Step 3: Validate mapping**
Run: `python scripts/validate_fields.py fields.json`
Fix any validation errors before continuing.

**Step 4: Fill the form**
Run: `python scripts/fill_form.py input.pdf fields.json output.pdf`

**Step 5: Verify output**
Run: `python scripts/verify_output.py output.pdf`
If verification fails, return to Step 2.
```

Two checks guard the result. Errors in the mapping must be fixed at Step 3 before any filling happens, and a failed verification at Step 5 sends Claude back to the field-mapping step, where `fields.json` is edited.